Claude Mythos 5.2, Mythos 5.1 and Mythos 5 support data residency on two of the three platforms that offer it. Data residency is the set of Claude Platform geographic controls that includes `inference_geo`, the setting for where inference runs. On the Claude API these models have it in the Messages API and in Managed Agents, and on Claude Models on Google Cloud (Anthropic managed) they have it in the Messages API. Claude Platform on AWS does not list them.